An HR director at a logistics firm is skeptical that staff outside the engineering group ever pick up AI tools once they are offered. He asks whether any large employer has published numbers on broad adoption.

Anthropic's customer story about TELUS, the Canadian communications technology company, gives three. It reported that 57,000 TELUS team members were actively using generative AI, meaning AI that produces text, code and similar content. Team members across all departments had created more than 13,000 custom AI solutions. Engineering teams were shipping code 30% faster. The second figure speaks most directly to his doubt, since those solutions came from every department and not only from developers. Jaime Tatis, Chief AI Officer at TELUS, said the change in how those 57,000 people work happened "in just a couple of years."